Support agents at Ingrid's company keep pasting the same refund procedure into their chats by hand. The procedure already lives on the MCP server she administers, and she wants the model to know where to find it without the host needing any catalog browsing.

The MCP Skills Extension (SEP-2640, created 2026-04-23) permits a simple pointer. A server MAY direct the agent to specific skill URIs from its `instructions` field, where a skill is an Agent Skills directory with a `SKILL.md`. Ingrid can write a sentence there such as "For refunds, see `skill://acme/billing/refunds/SKILL.md`."

No discovery machinery is required on the host, because the URI is simply present in the model's context and readable via the standard `resources/read` method. One limit applies: that read alone does not activate the skill. Only the host's own skill-loading path does so.